A finance manager at a payments startup runs everything in Google's office tools. While drafting a board update, she keeps switching tabs to fetch market figures, company filings and her team's earlier research.

Anthropic's Claude for Google Workspace is built for that setup. It works in Google Docs, Sheets, and Slides, and it lets finance users pull in market data, filings, and internal research straight from their sources.

To use it, she opens Claude from the sidebar of the file she is editing and keeps working where she already is. The same approach applies whether the board update is a document in Docs, a table in Sheets or a presentation in Slides. Teams that work in Excel, PowerPoint, Word, and Outlook have a separate product, Claude for Microsoft 365.